`strictPluginOnlyCustomization` is a Claude Code setting that, among other effects, stops user and project subagent files from loading. Those files can declare their own permission mode. For that reason, the HIPAA settings example README in the anthropics/claude-code repository advises that an organization which sets `disableAutoMode` to `"disable"`, removing auto mode, should keep `strictPluginOnlyCustomization` in its managed settings as well.